**Does Auto mode in Claude Desktop just stop working on February 16, 2027?**

Not across the board. What ends that day, at 10 AM Pacific Time (18:00 UTC), is the built-in safety check in Claude Code, which reviews Auto mode actions when your model provider doesn't. The result for Claude Desktop on 3P with Amazon Bedrock Mantle depends on whether the provider does the reviewing:

- Sessions that get the provider's review work as before.
- An action that needs a review and doesn't receive one waits for a user's approval or doesn't run.

App version matters too. After the check ends, turns in Auto mode can fail on Claude Desktop versions earlier than 19.9903.1, so update every device and confirm provider review for each selectable model before the date.